# `pull_request_review_write` in Claude Desktop v4.29.0

`pull_request_review_write`, a tool of the GitHub connector (a `managedMcpServers` entry with `server: "github"`), changed in Claude Desktop v4.29.0 (2026-10-27). It began asking before every call whatever `toolPolicy` says, and it was refused where Claude can show no prompt. `toolPolicy` can still block it. The same release updated the connector to github-mcp-server v2.0.2, whose new tools that make changes ask before every call unless `toolPolicy` allows them by name or with `"*"`.